**Adding a workspace column to our agent session table**

*We keep a database row for every Claude Managed Agents session we launch. How do I fill in the workspace at creation time? A coworker says that header trick only works for chat-style calls.*

Your coworker is mistaken. The `anthropic-workspace-id` response header isn't limited to the Messages API. The same accessors that read it there also read it from other Claude API endpoints, including the Claude Managed Agents APIs.

When you create a session, take `anthropic-workspace-id` from that creation response and save it in the row. Its value is the `wrkspc_`-prefixed ID of the workspace that your API key or access token resolved to, which tells you the workspace the session belongs to. If that is the default workspace, you get the default workspace's ID.